**Q: The Claude Agent SDK has `tools`, `allowedTools` and `disallowedTools`, and I keep mixing them up. What's the mental model?**

Think of two layers that those three options control.

**Availability** is whether a tool appears in Claude's context at all. You change it with the `tools` option, or by listing a bare built-in name such as `"Bash"` in `disallowedTools`.

**Permission** is whether Claude Code approves a call when Claude makes it. You change it with `allowedTools`, or with a scoped `disallowedTools` rule such as `"Bash(rm *)"`.

So `tools` affects only availability, `allowedTools` affects only permission, and `disallowedTools` can affect either one depending on whether the entry is a bare name or a scoped rule. Those are the TypeScript spellings. In Python, the two permission-related options are written `allowed_tools` and `disallowed_tools`.